A bakery chain's PHP app names seasonal pastries with Claude. After setting up console tracing, its developer began threading the tracing object through every function that builds a client, unsure whether each one needs it.

For console tracing with the Anthropic PHP SDK, the tracer provider, OpenTelemetry's source of spans, is registered globally and the client is a bare `new Client()` of class `Anthropic\Client`:

```php
Sdk::builder()
    ->setTracerProvider($tracerProvider)
    ->setPropagator(TraceContextPropagator::getInstance())
    ->buildAndRegisterGlobal();

$client = new Client();
```

Passing a provider is for the case where one client should use a specific one. That is done with `tracerProvider` in the `openTelemetry` option:

```php
$client = new Client(openTelemetry: ['tracerProvider' => $tracerProvider]);
```

The bakery has a single, globally registered provider, so the developer can drop the extra parameter from those functions.